The error log at a car-wash franchise shows a bare `400` with no code attached, produced each time Terraform tries to remove Claude from a closed location's Slack channel. The developer wonders whether toggling Claude off would unblock it.

It would not. In the Claude Tag API (beta, Claude Enterprise organizations only), a removal refused because Claude is on carries the code `slack_channel_enabled`. A `400` lacking any code points to a different cause: the channel has a setting that prevents removal through the API.

The job moves out of Terraform at that point. Stop managing the `anthropic_beta_claude_tag_slack_channel` resource, using a `removed` block or `terraform state rm` followed by deleting the block. Then ask an organization owner to remove the channel in claude.ai.